**`origin` on result messages**

`origin` is a field on the result messages `SDKResultSuccess` and `SDKResultError` in the Claude Agent SDK for TypeScript, added in version 0.2.126. It forwards the `SDKMessageOrigin` of the message that triggered the result. With it, a consumer can distinguish a result that a user prompted from one that is a `task-notification` followup.